**Cost of "You should know" checks**

"You should know" checks, made while that built-in Claude Code mod (v2.1.287 or later) is on, are background requests to the session's model. They count toward your plan's usage limits or your API costs. Each check sends the conversation so far with its tool results, followed by the mod's instructions and the text of your recent notes. The conversation part is read from the session's prompt cache on the same terms as Claude's own next request. The instructions, which run to several thousand tokens, and the reply from the side agent that performs the check are billed in full every time.